Members who are not admins can submit a request to have a new person invited to their organization, and the Compliance API keeps a record of the submission. To find these invite requests in the feed at `GET /v1/compliance/activities`, look for the activity type `end_user_invite_requested`, or supply that name in the `activity_types[]` filter.